Because command-running hooks, Claude Code mods, and local MCP servers are not confined by the shell-command sandbox in a Claude Desktop Code session, administrators may want to restrict which of them run at all. Three actions do this: disable user hooks, prevent mods that users installed from loading, and set the Claude Desktop key `isLocalDevMcpEnabled` to `false`.